**Onboarding letter: how our help bot gets its facts to Claude (Claude API, Go)**

Welcome to the team. Before you open the request code, it helps to know who does which job when the help bot answers a question about our developer documentation.

Retrieval is ours. The Go service finds the relevant passage and sends it to the Claude API as a `search_result` block, a content block that carries text supplied by the application. Claude's part is to answer, and the text that it cites comes back on the text blocks of the response. If a passage looks wrong in a request, start with our lookup, since the block holds what we put in it.

Picture the most common question we get. A developer types "How do I authenticate?". The service finds the sentence "Send the API key in the Authorization header." on the page `https://docs.example.com/auth`. With the Anthropic Go SDK, it builds one user message with two blocks in this order:

1. A search result block with that sentence as its content and that URL as its source.
2. A text block with the developer's question.

You may hear us discuss a second layout. The Claude API also accepts `search_result` blocks inside a tool result, which is the message content that returns a tool's output to Claude. Those two positions, the user message and the tool result, are the places where the block can go. Our service looks up the passage before the request is sent, so the user message suits it. A version of the bot that exposed the lookup as a tool would return its passages in the tool result.